**Matching the design description to the synopsis and schema**

A trial's design description should agree with its Protocol Synopsis (section 1.1) and its Protocol Schema (section 1.2). The same instruction notes that both scientific integrity and data credibility depend substantially on how the trial is designed. It is found in Section 4.1, Overall Design, of `FDA-Clinical-Protocol-Template.md`, the NIH/FDA template carried by the clinical-trial-protocol skill in the anthropics/healthcare GitHub repository.